**Registering, checking and removing a CRM connection in Zoom Revenue Accelerator**

Setting up a CRM API connection for Zoom Revenue Accelerator, seeing which registration is current, and removing the connection all happen on one path, with the HTTP method selecting the action:

```
POST   /zra/crm/settings   registerCrm
GET    /zra/crm/settings   getCrmRegistration
DELETE /zra/crm/settings   unregisterCrm
```

The right-hand column gives each operation ID. As recorded in the Zoom plugin's reference in anthropics/knowledge-work-plugins, the path that handles registration, lookup and unregistration is `/zra/crm/settings`, on base URL `https://api.zoom.us/v2`.